An admin panel for a physiotherapy exercise-plan writer has a "Reset and retry" button that disconnects a customer whenever setup reports a conflict. A support agent is about to press it for a sports clinic.

Under linked billing in Claude Platform OAuth (beta), that reset has a cost: unlinking a user profile stops billing that profile's customer. The clinic's error is `user_profile_already_linked` with a description starting `This user profile already has an active connection`, which means the profile is already tied to another Claude organization. The existing connection may be the right one. The person at the clinic might simply be signed in to an account that can't approve for the linked organization.

Before anything is unlinked, the agent asks the clinic one question: does it want to move to another organization? If it wants to stay, the connection is kept.